Amara pre-approved her build command in Claude Code with the rule `Bash(npm run build)`. Later, working in Manual mode, she was asked to approve `npm run build --watch` and assumed the rule was broken.

The rule did what it says. A Bash permission rule with no `*` matches one exact command, so `Bash(npm run build)` matches `npm run build` and not `npm run build --watch`. To cover a family of commands, she replaces the part that varies with `*`, which matches any text, including spaces. `Bash(npm run *)` matches `npm run build` and `npm run test --watch`, while `npm install` stays unmatched.

The `*` may sit at the start, in the middle, or at the end of a rule. Claude Code does warn at startup about an allow rule with a `*` before the subcommand, such as `Bash(git * main)`.